Priya, an administrator at a logistics firm, has been told to get rid of an outdated pricing sheet that someone added to a Claude project. She wants it removed for good, and she wants to do it from a script.

The Claude API's Compliance API has an endpoint for this job, called Delete project document. It deletes a project document for compliance purposes. The operation is a hard delete, which means the project document is removed permanently.

Priya sends a DELETE request to `/v1/compliance/apps/projects/documents/{document_id}`, putting the pricing sheet's document ID in place of `{document_id}`. Because the removal is permanent, she checks the ID against her ticket before running the call. A successful response carries the `type` value `"claude_project_document_deleted"`, which confirms the deletion.